**`jobs.get` in BigQuery**

`jobs.get` is the BigQuery REST API method for polling a job's status. It takes a `location` parameter and returns `status.state`, `status.errorResult`, `status.errors[]` and `statistics`. The state is one of three values: `PENDING`, `RUNNING` or `DONE`. The bigquery-api skill in claude-tag-plugins gives its path as follows, with `{p}` for the project and `{jobId}` for the job being checked.

```
GET /projects/{p}/jobs/{jobId}
```